**Q: Our company pays for most things through Google Cloud, and I saw "Claude Models on Google Cloud (Anthropic managed)" as an option. What is it, and can our desktop users run on it?**

Claude Models on Google Cloud (Anthropic managed) is the Claude API itself. Anthropic operates the service, and the billing goes through Google Cloud. If your organization subscribes to it, you can use it with Claude Desktop on 3P, meaning Claude Desktop configured for third-party inference. You connect the app to one of your Claude workspaces. The setup needs a Google Cloud project that is set up for the service, the workspace's ID, and Claude Desktop 19.9903.0 or later on each device.